A law student has just opened his first pull request to anthropics/claude-for-legal, Anthropic's repository of Claude for Legal plugins. An automated comment has appeared asking him to confirm an agreement, and he wonders how to get the check to pass. The comment comes from the CLA Assistant bot. Contributors to the repository must sign the CLA, the agreement kept in `CLA.md`, and on a first pull request the bot posts a link to it and asks for confirmation. According to the repository's `CONTRIBUTING.md`, he replies with this sentence:

```
I have read the CLA Document and I hereby sign the CLA
```

After that reply, the check will pass. Signing is needed only once, so he will not have to repeat it when he opens later pull requests.